**After the OAuth code exchange succeeds, we plan to show "Billing is now active." Any problem with that wording?**

It can be false. In Linked billing, the beta feature of Claude Platform OAuth apps for billing Claude API usage to customers, a successful code exchange establishes that the customer's Claude organization is linked to your app. It doesn't establish that Anthropic can charge them, because an organization is able to link before it can be billed, for instance when it hasn't set up billing yet. Tell the customer that they are linked instead. If the organization can't be billed, requests that you try to charge to it can be refused with `user_profile_not_billable`.